# Long agentic tasks on Claude Opus 5.6: room, memory and reporting

An agent that works through hundreds of tool calls faces three practical questions: how much fits in context, what survives when context is trimmed, and how the user learns what is happening.

**Room.** Code coming from Claude Opus 4.5 or 4.1 sees the context window grow from 200k to 1M tokens, with no beta header. The range of tasks widens too: for developers leaving Claude Opus 4.7, 4.6, 4.5 or 4.1, Claude Opus 5.6 supports the browser use tool for work inside webpages.

**Memory.** Two beta features manage context, and each needs attention on this model. With compaction, Claude Opus 5.6 writes long summaries, so a low `max_tokens` can cut a summary off or leave it missing. Requests that can compact need a limit of at least 16,000, or at least 64,000 at `xhigh` or `max` effort:

```json
{
  "model": "claude-opus-5-6",
  "max_tokens": 64000,
  "output_config": { "effort": "xhigh" },
  "messages": [{ "role": "user", "content": "..." }]
}
```

Context editing clears tool results. Claude 5.5 and earlier models are warned first, whereas Claude Opus 5.6 gets no warning. Verify that the agent stores needed results in time, for instance with the memory tool. Where it doesn't, list the tools that return those results in the `exclude_tools` option.

**Reporting.** Claude Opus 5.6 writes progress updates on its own during long agentic tasks, which is new for code built on Claude Opus 4.6, 4.5 or 4.1. A harness that forces status messages on a schedule, such as after every three tool calls, should replace the schedule with a prompt for progress updates.